Visitors to a landscaping company's website fill in a quote request built in HubSpot, but the owner's web consultant sees fewer submissions than expected. Many of the leads that do arrive show no clear record of which campaign sent them.

The consultant's questions fall under hubspot-forms-and-lead-capture, a skill included in HubSpot Skills - Automations.app, a plugin listed in the Claude marketplace. It audits four things: HubSpot forms, lead capture conversion, consent fields, and campaign source mapping. Lead capture conversion concerns how well forms turn visitors into leads, which relates to the low submission count. Campaign source mapping concerns how leads are tied to the campaigns they came from, which relates to the unlabeled inquiries.

She obtains the skill by adding the plugin, using the "Add to Claude" button on its marketplace listing.